Claude Code is called the closest thing to a "bare metal" harness for Claude's raw agentic power in the Claude Agent SDK cookbook README, part of anthropics/claude-cookbooks. The README explains the phrase as a minimal yet complete and sophisticated interface, one that lets the model's capabilities show with the least possible overhead. It attributes this to abilities such as tool use and error recovery.